**Q: For patents in an asset-comps analysis, the USPTO link is the default, isn't it, since that's the official office?**

It is the other way around. The asset-comps writing style guide in anthropics/life-sciences tells Claude to link Google Patents, and the reason it gives is accessibility. The link pattern uses the patent's publication number:

```
https://patents.google.com/patent/<publication number>
```

A USPTO link is listed as the alternative, to be used if the official text is needed. The same guide places patent numbers and expiry dates among the items that must always be cited with an inline link, so a patent mentioned with its number or expiry date in the analysis needs a link.